**Q: Which stages of software development did organizations say AI saved them time on? I run an engineering org and want the breakdown.**

The time savings appeared at every stage, and at nearly the same rate. In the Anthropic and Material survey behind the 2026 State of AI Agents Report, organizations reported savings in planning and ideation (58%), code generation (59%), documentation (59%), and code review and testing (59%). Planning and ideation trailed the other three stages by a single point. Anthropic's December 9, 2025 summary described these savings as covering the entire development lifecycle. The figures are self-reported by the over 500 technical leaders who took the survey.